**Q: I've used projects in claude.ai chat for ages to keep files and chats together. Isn't the Projects feature in Claude Code the same thing?**

They share a name but work differently. What you've been using is a classic project, the earlier kind of project in claude.ai chat and Cowork. Classic projects group conversations and reference files, and they have no threads.

The newer Projects, in public beta on Pro, Max, Ultra, Team, and Enterprise plans, is one ongoing conversation where Claude coordinates related work. You tell it what needs doing and it starts a thread for each task, with the threads running in parallel. Threads are the quickest way to tell the two apart: a classic project never has them.